On Amazon Bedrock, changing only the model ID from Claude Sonnet 5.5 or Claude Opus 5.5 to Claude Opus 5.6 breaks computer use code that declares `computer_20251124`, and the request fails with a 400 error. To recover, remove the old version's beta header and revise the agent loop, for example so that it handles every `tool_use` block in a turn and reads each action from the block's `name`. The old tool declaration gives way to the toolset that Claude Opus 5.6 supports, `computer_toolset_20260801`.